**Q: Which AWS resources does the long-horizon coding agent demo create?**

Anthropic's riv2025-long-horizon-coding-agent-demo repository defines its CDK stack, `claude-code-reinvent`, in `infrastructure/lib/claude-code-stack.ts`. The stack provides an ECR repository for the agent's Docker images and an EFS file system that keeps the agent workspace across container restarts. Secrets Manager holds the GitHub token and other secrets. The CloudWatch log group is named:

```
/aws/bedrock-agentcore/runtimes/<YOUR_RUNTIME_ID>-DEFAULT
```

There are two S3 buckets, one for screenshots/CDN and one for deploy-preview. Two CloudFront distributions serve the screenshots CDN and the generated app preview. The IAM roles are `claude-code-agentcore-role` for the container and an OIDC role for GitHub Actions.